Some TypeScript programs must supply one particular key to the Claude API client instead of relying on credentials resolved from the environment, such as `ANTHROPIC_API_KEY`. For that situation alone, the SDK's constructor accepts the key directly in its options object, under the property named `apiKey`. Local development should still prefer environment credentials to a hardcoded value.

```typescript
import Anthropic from "@anthropic-ai/sdk";

// Only when a specific key must be injected
const client = new Anthropic({ apiKey: "your-api-key" });
```